A beekeeping journal on the Claude API keeps one chat open for a whole season. Its developer wrote code that condenses old entries in the background and retains only the latest turns, and wants Claude's thinking in those retained turns to stay valid.

On-demand compaction is the append-only form for this kind of background or keep-tail compaction. It is a beta, `compact-2026-09-04`, requested with this field:

```json
"compaction": {"type": "summarize"}
```

The API writes the summary as a signed `compaction` block, and thinking in the kept turns stays valid. This form exists on the Claude API, Claude Platform on AWS, Google Cloud Vertex AI, Microsoft Foundry and Claude in Amazon Bedrock (`bedrock-mantle`). Models differ by platform, so treat it as unavailable for any model not documented on that platform, such as Claude Fable 5.2, Claude Mythos 5.2 and Claude Mythos 5.1 on Amazon Bedrock.